An IT administrator at a company on an Enterprise plan receives a ticket. A developer saw `/upgrade` in a friend's Claude Code menu, cannot find it in her own, and asks whether her installation needs repair.

Nothing is broken. Not every Claude Code command appears for every user, because availability depends on the platform, the plan and the environment. `/upgrade` is a direct example, since it doesn't show on Enterprise plans.

The administrator tells her to type `/` in a Claude Code session to see the commands available to her, and not to expect a match with someone else's menu. He adds a second possible reason for a missing entry: Claude Code hides a few commands from the menu until their full name is typed.